# A conversation about parallel work in Claude Code

**Junior developer:** I want Claude Code to investigate a bug without filling up the main conversation. What handles that?

**Senior developer:** The `Agent` tool. It spawns a subagent, which takes on the task with a context window of its own.

**Junior:** I've also heard about teammates.

**Senior:** Those come from agent teams. When agent teams are enabled, an `Agent` call that includes a `name` can launch a teammate instead.

**Junior:** How do I see whom Claude can talk to?

**Senior:** Run `/list-agents`. The `ListAgents` tool backs it and lists the agents and sessions that Claude can message with `SendMessage`. The tool shows up only in sessions that have cross-session messaging enabled.

**Junior:** And if I want the fix made in a separate checkout?

**Senior:** `EnterWorktree` creates an isolated git worktree and moves into it. It can also switch into a worktree that already exists.

**Junior:** We host on GitLab. Can Claude deal with review threads there?

**Senior:** On Claude Code v2.1.348 or later, the `CodeHost` tool can post a comment, resolve a thread, or re-run a failed GitLab or Azure DevOps check. It's available during a `/ship` or `/steward` watch on GitLab, Bitbucket or Azure DevOps, but a limited watch doesn't get it.

**Junior:** Whose name goes on those comments?

**Senior:** Yours. `CodeHost` acts under your name.